Someone at a surveying company discovered that padding a report with extra images gets it past upload screening and into Claude. The developer had capped screened files at 10 MB.

Two beta file settings in Inference hooks, the Claude Enterprise feature that consults an AI security server, explain it. **Largest file size (MB)** takes whole numbers from 1 to 30, defaults to 30 and can't exceed 30, with 1 MB meaning 1,048,576 bytes. **Files over the limit** decides the fate of a bigger file that a file check covers.

The company had chosen **Allow with no check**, which passes such a file without sending the server a file frame, so enlarging a file skips the check. Selecting **Block (default)** refuses it instead, except in shadow mode (where denials block nothing) or outside the rollout percentage.